Claude Cowork appears in Claude Academy's nonprofit hiring tutorial answering a workplace policy question from the handbook. The newly hired development associate asks whether she can keep a gift card from a donor, and Claude takes its answer from the handbook. This moment comes after Claude has built the hiring packet and planned the associate's first 90 days.